**Why the same Claude user might look like two people**

A developer notices that someone who signed in with Claude on the product and then added the connector arrived with two different identifiers. This happens in the signing in with Claude beta when the product and the connector use separate Claude Console OAuth apps, and it can leave the person with two accounts. Sharing a single app avoids it, since what differs from app to app is the person's `sub`.